**`is_allowed`, an example URL test for the browser toolset**

`is_allowed` is an example check, not production grade, for a URL policy in the Python SDK's beta browser toolset. It accepts `about:blank`, adds `https://` when no scheme leads the URL, turns `\` into `/` as browsers do in web URLs, and parses with `urlsplit`. Only `http` or `https` URLs on a listed host or its subdomains pass. TypeScript's `isAllowed` follows the same logic using `URL.parse`.

```python
import re
from urllib.parse import urlsplit

ALLOWED_HOSTS = ("example.com", "iana.org")
SCHEME_PREFIX = re.compile(r"[a-z][a-z0-9+.-]*:", re.IGNORECASE)

def is_allowed(url: str) -> bool:
    if url.lower() == "about:blank":
        return True
    with_scheme = url if SCHEME_PREFIX.match(url) else f"https://{url}"
    try:
        parts = urlsplit(with_scheme.replace("\\", "/"))
    except ValueError:
        return False
    host = parts.hostname or ""
    listed = any(host == name or host.endswith(f".{name}") for name in ALLOWED_HOSTS)
    return parts.scheme in ("http", "https") and listed
```